A backend developer is designing a function that lets Claude point at part of a scanned form. She is undecided between percentages, a centre point with a radius, and a corner with width and height.

The Claude Cookbook's zoom tool for the Anthropic Python SDK settles on two corners in absolute pixels:

```python
from anthropic import beta_tool

@beta_tool
def zoom(x1: int, y1: int, x2: int, y2: int, image_index: int = 0) -> list:
    """Zoom into a rectangular region of an image to see it magnified."""
```

`x1` and `y1` are the left and top edges; `x2` and `y2` are the right and bottom edges. `x2` must be greater than `x1`, and `y2` must be greater than `y1`. The values refer to the image as Claude sees it, with the origin at the top-left corner, so the form is resized on the client first and the coordinates match that copy. `image_index` defaults to 0, the first image. The returned list holds content blocks: a text note and the magnified crop.